**Questions and Answers on the Trade Study Decision Memo**

*What is the decision memo?*
It is the document that the trade-study-report skill in the Claude for Manufacturing plugin produces for a trade study. It is what gets read in the review and defended afterward.

*Which sections does it carry?*
There are five: Recommendation, Reasoning, Sensitivity finding, Ruled-out options and Residual risks.

*Can the sensitivity finding be left out when the winner is clear?*
No. The skill requires it in every memo, per its `sensitivity-analysis.md` reference. The finding says that the result is stable, or that it is fragile and at what weighting of the criteria it flips.

*What format does the memo take?*
It follows the plant's own trade study template, which is a controlled document. If the plant has no template on file, the memo is written in a plain neutral format and the missing template is named.

*Is the house artifact style ever used?*
Only for a separate internal comparison view, which may use it. The memo never takes that style.

*How good does the memo have to be?*
The skill's bar is a document that an engineer would put their name on. Such a memo states a recommendation, defends it with the evidence and the sensitivity finding, names the options that didn't make it and why, and is honest about what remains unresolved. A memo that reads like a printout of the scoring table with one sentence on top falls short of that bar.